**Which dependency has the MCP helper code for the Anthropic Java SDK? I'm on Gradle.**

Look for `anthropic-java-mcp` in the `com.anthropic` group. This add-on artifact holds the client-side MCP helpers for the Anthropic Java SDK. It is installed together with the main library, so your Gradle build needs two lines:

```kotlin
implementation("com.anthropic:anthropic-java:3.27.0")
implementation("com.anthropic:anthropic-java-mcp:3.27.0")
```

Keep the first line, because `anthropic-java` supplies `AnthropicOkHttpClient`. Both dependencies carry version `3.27.0` here, and they need to stay matched. The MCP add-on has its own Java version requirement, so check it before assuming it equals that of the main artifact.